**Q: Our staff type things like "the 0142 job", but my lookup needs the whole job number. Can the tool description tell Claude how to clean that up?**

It can. The `description` in a Claude Messages API tool definition may tell Claude how to prepare inputs before calling the tool. A Claude Academy example, built around the fictional consultancy Meridian, handles this case:

```text
if only a partial
number is given (e.g. 'the 0142 job'), normalize it to the full
MEG-YYYY-NNNN format before calling. Pass the fields parameter to
fetch just the fields the question needs instead of the whole
record.
```

The first instruction asks Claude to expand a partial job number to the full format, such as `MEG-2026-0142`. The second tells it to use the tool's `fields` parameter so that it fetches only the facts the question needs.